**What URL and `jwks` value register GitHub Actions for federation?**

*Anthropic Admin API, Python. I know the concept and just need the arguments.*

In workload identity federation (WIF), an issuer is the party whose tokens your federation rules match. For GitHub Actions, the issuer URL is `https://token.actions.githubusercontent.com` and `jwks` is `{"type": "discovery"}`:

```python
issuer = client.beta.organization.federation.issuers.create(
    name="github-actions",
    issuer_url="https://token.actions.githubusercontent.com",
    jwks={"type": "discovery"},
)
```

Authenticate with an `org:admin` OAuth token in `ANTHROPIC_AUTH_TOKEN`. Federation issuer endpoints reject API keys, including Admin API keys. Save `issuer.id`, since a federation rule refers to it through `issuer_id`. The method is in SDK releases from August 26, 2026 on.